Two figures in an Anthropic customer case study measure how developers responded to AI-written code review comments: 67% of the AI suggestions led to code changes (the implementation rate), and the comments drew a positive feedback rate of 96%. Both numbers describe Graphite Reviewer, the Claude-powered code reviewer built by the developer platform Graphite.